"File not found," reports Claude in a bus-timetable optimizer, referring to a ridership table it wrote earlier in the same turn. The problem shows up only on jobs long enough to be interrupted and resent.

The interruption is `stop_reason: "pause_turn"`, which the Claude API returns when the server-side sampling loop for tools such as code execution reaches its iteration limit. The app's manual loop correctly appends the paused response and resends, but it omits the `container` parameter. The resumed turn then runs in a new container (the code execution sandbox), and files written before the pause are gone.

Passing the last `container.id` received fixes it. In Python:

```python
messages.append({"role": "assistant", "content": response.content})
response = client.messages.create(
    model="claude-opus-5-6", max_tokens=16000, messages=messages,
    tools=tools, container=last_container_id,
)
```

If a later response has no `container`, keep the ID already stored.